**User-created skills**, skill sharing, and **Share with groups** are settings in the "Policy" tab of **Organization settings > Plugins & skills**. In a Claude Enterprise organization with the HIPAA configuration applied, creating skills in Claude and Cowork requires an Owner to turn on both **Skills** and **User-created skills**. Sharing a skill with one member or the whole organization requires skill sharing, and sharing with a group requires **Share with groups**. Anthropic's Business Associate Agreement (BAA) covers none of these activities. Record a skill in Cowork, where Claude watches the screen, is not available.